A second-year microbiology student planning her first independent project keeps reading papers at random and cannot tell when a search would change a decision. Skill 9, the Meta-Framework of the scientific-problem-selection skill in the bio-research plugin (Anthropic's knowledge-work-plugins GitHub repository), guides users through Skills 1-8 and ties PubMed searches to six of them, each with its own purpose:

- Skill 1 (Ideation): assess generality, find precedents, gauge competition.
- Skill 2 (Risk): technical feasibility, biological evidence, benchmarks.
- Skill 3 (Impact): field exemplars, evaluation frameworks, benchmarks.
- Skill 4 (Parameters): successful parameter choices and cautionary tales.
- Skill 6 (Adversity): productive pivots and upgrade examples.
- Skill 8 (Integration): communication models and comprehensive references.

While weighing risk, she would look for evidence that her method is feasible. She would save stories of productive pivots for the adversity step.